'main line stalled — no universal progress' is the phrase that the judge of `/math-proof:siege` (math-proof plugin) must write when the last two rounds made no progress on its chain of proof. The judge, which plans each round of worker queries, then says in one line how its sketch or decomposition differs from last round's. Opening another special case or turning to other routes for breadth is forbidden. Unless the judge is due to return to an already proved goal and conclude, the wave of queries goes to the missing statement, the one unproved step of the chain.